**My URL policy prepends `https://` before checking the host, yet my driver's `navigate` still received a bare `example.com`. Is that a bug?**

No. In the browser toolset of Anthropic's Python and TypeScript SDKs (beta), an allowed URL reaches `navigate` exactly as Claude wrote it. Whatever your policy normalized for its own check isn't handed on, so the string may have no scheme.

Anthropic's example handles this by applying one rule in two places. Its policy check, an illustration and not a production policy, does this:

```python
SCHEME_PREFIX = re.compile(r"[a-z][a-z0-9+.-]*:", re.IGNORECASE)
with_scheme = url if SCHEME_PREFIX.match(url) else f"https://{url}"
```

The example's `backend.goto`, the wrapper method that loads the page, likewise adds `https://` to a URL that doesn't start with a scheme. Give your backend the same rule so that it and the policy interpret a schemeless URL identically.